**Q: When Clinical Trial Forecast finishes, where do I look, and what's in each file?**

Anthropic's Clinical Trial Forecast skill writes its results to `outputs/deliverables/` inside your run folder.

- `forecast_summary.json` holds the probability of success along with its Monte Carlo error, which is how much the number moves from simulation noise alone.
- `forecast_report.md` and the matching `.html` file contain the report, with numbered sources.
- `forecast_claim_ledger.md` lists each headline claim next to the verdict of the checker that examined it.
- `model/` contains the model's inputs, the code an agent wrote, its results and the critiques.

The headline number is in the summary file, while the ledger and `model/` folder show how it was checked and built.